`/rsa` is a custom slash command that Anthropic growth marketer Austin Lau created in Claude Code for Google's responsive search ads (RSAs). Typing it starts his Google Ads copy workflow:

```
/rsa
```

Claude Code then asks for campaign data, existing copy and keywords. It cross-references those inputs against Agent Skills that Austin created for three things: Anthropic's brand tone and voice, product accuracy, and Google Ads RSA best practices.